**`stop_reason: "tool_use"` and `MAX_TOOL_TURNS`**

`tool_use` is the `stop_reason` value in an Anthropic Messages API response that means Claude wants to call tools. The TypeScript client from the "Build an MCP client" tutorial (Model Context Protocol docs, 2026-07-28) reacts by running the requested tools on the MCP server and going around its loop again. That repetition is bounded by the constant `MAX_TOOL_TURNS`. When the bound is reached, the client stops and tells the user why:

```typescript
if (turn === MAX_TOOL_TURNS) {
  finalText.push(`[Stopped after ${MAX_TOOL_TURNS} tool-use turns]`);
  break;
}
```